The `effort` parameter steers how much a Claude model thinks, and its default on the Claude API varies by model:

| Default `effort` | Models |
| :-- | :-- |
| `high` | Claude Fable 5.1, Claude Fable 5.2 |
| `medium` | Claude Opus 5.6, Claude Sonnet 5.6, Claude Haiku 5.5 |

The level chosen at the start of a conversation is not permanent. A feature called per-message effort allows a different level partway through, and the change does not invalidate the prompt cache.